**I'm mapping the Claude API's revoke-key response into my own types. Which fields are objects rather than plain values, and what's inside them?**

Three fields are nested objects in the example 200 response for Revoke API Key, the beta organization endpoint `POST /v1/organizations/api_keys/{api_key_id}/revoke`: `created_by`, `principal` and `scope`. This excerpt shows them:

```json
{
  "created_by": {
    "id": "user_01WxYzAbCdEfGhJkMnPqRsTu",
    "type": "user"
  },
  "principal": {
    "type": "user_actor",
    "user_id": "user_01WxYzAbCdEfGhJkMnPqRsTu"
  },
  "scope": {
    "type": "workspace",
    "workspace_id": "wrkspc_01AbCdEfGhJkLmNpQrStUvWx"
  }
}
```

Watch the naming: `created_by` uses `id` with `type` `"user"`, `principal` uses `user_id` with `type` `"user_actor"`, and `scope` uses `workspace_id` with `type` `"workspace"`. These are the shapes in one example of the returned `BetaAPIKey` object.